Claude can be connected to Gmail, Google Drive, Slack and other tools, which gives it context from across an enterprise's stack. Enterprises can also use Claude directly inside Microsoft 365 or with Google Chrome. Anthropic describes both capabilities on its enterprise solutions page under the heading "Tailor Claude to your business".